In Claude for Manufacturing, `onboarding` step 10 asks for margin as a default plus any customer or job type that differs, then writes it as JSON. The rate values are shown back once, in their own section of the approval draft, so a typo can be caught before anything is written. An explicit yes is required; then each value is recorded as confirmed, with the name of the person who gave it and the date:

```markdown
- **Margin rules:** confirmed `{"default":0.32,"by_customer":{"EXAMPLE-AEROSPACE":0.28},"by_job_type":{"prototype":0.45}}` - given by Pat Doyle, 2026-10-02
```